A chess-coaching app on Claude Fable 5.2 has a "deep analysis" button. Pressing it makes the app send a different `output_config.effort` on the next request, and the developer worries about losing prompt cache hits on long game discussions.

Effort is the parameter that controls how deeply Claude Fable 5.2 thinks. To change it partway through a conversation without losing prompt cache hits, use per-message effort. The app sends a `role: "system"` message that carries the effort change, instead of altering `output_config.effort` between requests. For this app, the button would add that message to the conversation and leave the request-level setting alone. Per-message effort is in beta and is available only on some platforms, so confirm support on your platform before moving the logic over.